A researcher builds disposable virtual machines with no internet access to try large automated code rewrites. Nothing in them matters once the experiment ends, and clicking through approvals defeats the purpose. He also wonders about using the same setup on his laptop.

For the throwaway machines, Claude Code's `bypassPermissions` mode fits. It disables most permission prompts and safety checks so tool calls execute immediately. That includes writes to protected paths, the small set of paths holding repository state and Claude's own configuration.

```bash
claude --permission-mode bypassPermissions
```

The laptop's own system is the wrong place for it. The mode should only be used in isolated environments like containers, VMs, or dev containers without internet access, where Claude Code cannot damage the host system.